**Q: Every session of our report-writing agent starts with a few spreadsheets as input. In the cloud setup we passed them as `file` resources. What's the equivalent once the sandbox runs on our hosts?**

You put the spreadsheets in place yourself. In Claude Managed Agents (beta), `file` session resources are a cloud environment feature, where Anthropic manages file mounting. A self-hosted sandbox doesn't have them, so they stop working after the switch.

Staging input files becomes part of your own setup: the agent's bash and file tool calls are executed by your worker, a program on your infrastructure, and the inputs have to be available there. The same handover applies to `github_repository` session resources, which leaves mounting a GitHub repository to you as well.